**Anthropic's Go SDK on Bedrock: where do the AWS keys go?**

*A Go developer:* I can't see an argument for credentials. How do I build a client for Claude Opus 4.6 with global routing?

**Answer:** Import the SDK plus its `bedrock` subpackage and pass `bedrock.WithLoadDefaultConfig`, which uses the default AWS credential provider chain. The `global.` prefix on the model ID selects Amazon Bedrock's global endpoint.

```go
package main

import (
	"context"
	"fmt"

	"github.com/anthropics/anthropic-sdk-go"
	"github.com/anthropics/anthropic-sdk-go/bedrock"
)

func main() {
	client := anthropic.NewClient(
		bedrock.WithLoadDefaultConfig(context.Background()),
	)

	message, err := client.Messages.New(context.Background(), anthropic.MessageNewParams{
		Model:     "global.anthropic.claude-opus-4-6-v1",
		MaxTokens: 256,
		Messages: []anthropic.MessageParam{
			anthropic.NewUserMessage(anthropic.NewTextBlock("Hello, world")),
		},
	})
	if err != nil {
		panic(err)
	}
	fmt.Printf("%+v\n", message)
}
```

Pin the SDK to the last major version before API version `2026-10-21`. The latest SDK sends that version by default, models numbered 4.6 or lower don't support it on Bedrock, and such requests can return a 400 error.